A sanity check in a real-estate brokerage's usage pipeline assumes that a conversation appears in only one bucket per day. It starts flagging agents whose conversation tally and working-session tally both rose.

The assumption does not match List User Activity in the Claude Enterprise Analytics API after the session counting change of November 20, 2026, which rolled out to chats gradually. Inside `chat_cowork_unified_metrics`, a chat counted in `chat.distinct_conversation_count` on each day that it got a message, even a message that counted in the `sessions` object, so that figure could be higher.

Separately, `sessions.distinct_session_count` could be higher, or lower for some users. Under the new rule, a session begins when Claude first successfully runs a Bash command, creates a file, or edits a file on a UTC day, and ends with that day. The check should allow one chat to appear in both counts.